Version 0.1.0-alpha.1 of the Anthropic Ruby SDK (anthropic-sdk-ruby), dated 2025-04-08, included two changes related to concurrency. The SDK's enum classes were made thread safe. The release also added support for overlapping HTTP requests within the same Fiber, where a Fiber is Ruby's lightweight unit of execution that can be paused and resumed.